Diego, a junior developer at a translation agency, is staring at the block of settings at the top of a new Claude Code skill file, unsure which lines he must fill in. That block is the frontmatter of SKILL.md, and the example-skill template in Anthropic's claude-plugins-official repository lists four fields for it.

Two are required: `name`, the skill identifier, and `description`, the trigger conditions that describe when Claude should use the skill. Two are optional: `version`, a semantic version number, and `license`, for license information or a reference to it. The example-plugin's README shows a model-invoked skill using three of them:

```yaml
---
name: skill-name
description: Trigger conditions for this skill
version: 1.0.0
---
```

Diego has to write `name` and `description`; he can add `version` or `license` if his agency wants them.